When someone uses Claude through an account tied to their organization's Team or Enterprise plan, that person holds what Anthropic calls a Claude for Work account. Team and Enterprise are the two plans covered by the Claude for Work name. Accounts on Claude Free, Pro, Max or Ultra fall outside this category, because those plans are consumer products.